A print shop's developer is handing Claude's link to the private job-queue server over to a new colleague and needs a short list of who does what.

For MCP tunnels on Claude Platform (research preview), which connect a workspace to private Model Context Protocol (MCP) servers, the shared responsibility model supplies that list. Anthropic handles tunnel access control and ensures that Claude sends requests only to tunnels owned by your organization.

The shop's column is longer. It restricts network access for the proxy (the routing component inside its network) and for the MCP servers, and it adheres to Anthropic's deployment guidance for tunnels. All content and traffic that transits the tunnel is its responsibility too, along with compliance with applicable third-party acceptable-use policies. Cloudflare's policy is among those, as the tunnel transport runs on Cloudflare's network.